Two weeks into a role as head of finance, Daniel wants to know who actually approves supplier payments and how that step connects to the purchasing team. He also wants to see what colleagues said, not just a summary he has to take on trust.

His company uses Ontora, which gathers knowledge from employees through AI-led conversations, and the Ontora connector lets him put these questions to Claude. The connector's marketplace listing says that answers are grounded in the team's knowledge and source evidence. Through Claude, Daniel can find the relevant people, teams and processes and explore how they relate to one another. When he wants to check an answer, he can review the supporting quotes, transcripts and reports behind it, which is how he traces a claim about payment approvals back to an employee's words.